**When orchestration is off, should I drop the Workflow tool and lower the effort level?**

Anthropic's Python orchestration mode example for the Claude API does neither. Its main loop sends the same effort setting and tool list in both states:

```python
with client.messages.stream(
    model=self.model,
    max_tokens=64000,
    system=SYSTEM_PROMPT,
    output_config={"effort": EFFORT},
    tools=[WORKFLOW_TOOL, BASH_TOOL],
    messages=self.messages,
    timeout=REQUEST_TIMEOUT_SECONDS,
) as stream:
    response = stream.get_final_message()
```

The example uses `claude-opus-5-6`, with `EFFORT = "xhigh"` and `REQUEST_TIMEOUT_SECONDS = 600`. Setting effort at the top level of the request needs no beta header. The mode itself is switched by mid-conversation system messages in `messages` (on models and platforms that support them). With the mode off, the Workflow tool, which fans work out to subagents, stays available on per-request opt-in.